Organizations with Legacy Zero Data Retention can still start a workspace directly on Enterprise Frontier Safeguards (EFS, beta) by creating it with their own Amazon S3 bucket attached. The same route is the alternative when an attach fails with a `message` saying the workspace can't move to your own storage. A brand-new workspace gets no shortcut on timing, since the attach still needs time to apply. In the Claude Admin API, put the attach settings into Create Workspace under `inference_data_privacy`, named `InferenceDataPrivacy` for Go and C#, `inferenceDataPrivacy` for PHP and Java.